**We start support chats on `claude-sonnet-5-5` and want to hand hard cases to `claude-opus-5-6`. How does that work once the chat is on a Claude API message thread?**

The handoff needs a new thread. Message threads (beta) keep the conversation on the server, and `model` is a fixed field that must match the create request on every turn. A continue request can't change it, and it can't change `system`, `tools`, or any other create-only or fixed field either. Send your complete copy of the conversation in a fresh create request with the new values, then continue from that response's `id`. In Python, `full_history` holds every message so far:

```python
escalated = client.beta.messages.create(
    model="claude-opus-5-6",
    max_tokens=1024,
    system="You are a support agent for Acme. Keep replies short.",
    messages=full_history,
    thread={"type": "create"},
    betas=["message-threads-2026-08-12"],
)
```